**Coordinating many subagents for a single result (TypeScript Agent SDK)**

Some jobs call for many subagents working in the background under a script's control, with their work returned as one consolidated result. Such a script is called a dynamic workflow, and the tool that runs it is `Workflow`, which needs Agent SDK v0.3.149 or newer. The input has to identify what to run through `script`, `name` or `scriptPath`; one of the three is the minimum.

```typescript
const input: WorkflowInput = { name: "my-saved-workflow" };
```